Silences, filler words and mistakes can be removed from a recording with a single request to Claude, rather than a separate instruction for each. This applies to videos kept in Tella, a tool for recording and sharing screen recordings, demos, tutorials and talking-head videos. The feature is the clean-up function of the Tella connector, which is listed in the Claude marketplace.